`/legal-builder-hub:customize` is the command for the `customize` skill of the Legal Builder Hub plugin, which lives in Anthropic's claude-for-legal GitHub repository. It lets a user change one thing in their Builder Hub profile without re-running the whole cold-start interview (the plugin's first-run setup) and without hand-editing YAML. The command accepts an optional argument, either a section name or a description of the change, as its argument hint shows:

```yaml
argument-hint: "[section name, or describe what you want to change]"
```